**Picking a hook type that actually enforces a rule**

Enforcing a rule in Claude Code means taking the decision away from model judgment. Three hook types do that: `command` runs a shell command, `http` posts to an endpoint, and `mcp_tool` calls a tool on an MCP server you've connected. Handing the decision to a second model only moves the judgment call elsewhere, which is what `prompt` and `agent` hooks do. They remain non-deterministic, so a rule like always formatting after an edit shouldn't depend on them.